Marco, a sales engineer, remembers that a colleague sent him a pricing note but cannot recall whether it was in an open channel or a one-to-one chat. He wonders which kind of search will reach it.

The slack-search skill, from the partner-built Slack plugin in anthropics/knowledge-work-plugins, describes two message search tools that differ in reach and in consent. `slack_search_public` searches public channels only and does not require user consent. `slack_search_public_and_private` searches all channels, including private channels, DMs (direct messages) and group DMs, and it requires user consent.

If Marco's note was posted in a public channel, the first tool can find it. If it sat in a DM or a private channel, the second tool is the one that covers it, and Marco has to give his consent for that search.